**How to propose a new MCP Working Group**

Someone who wants to start a Model Context Protocol (MCP) Working Group needs to name its Facilitators, explain the interest or use cases behind it, and state which Issue, PR or SEP (MCP proposal) it plans to procure first. Naming Maintainers is optional. The explanation ideally comes from an Interest Group, MCP's discussion-oriented group type, but any origin is accepted. These answers go into a template in the Discord channel #wg-ig-group-creation. SEP-1302 (2025-08-05) set this procedure; it is Final and does not record changes made after finalization.